**Q: I'm watching `design_project_sharing_updated` to catch every new person who gets into a Claude Design project. Is that enough?**

It isn't. In the Compliance API feed (`GET /v1/compliance/activities`), `design_project_sharing_updated` (object `DesignProjectSharingUpdated`) covers a project's link-sharing settings: who the project's link works for, and what people opening the project through that link may do. The `new_link_permission` field gives the permission after the change, as "view", "comment", or "edit".

Access granted to individual members is reported separately, in `design_project_member_added`. To follow both link changes and member grants, request the two types together:

```
GET /v1/compliance/activities?activity_types[]=design_project_sharing_updated&activity_types[]=design_project_member_added
```